A front-end engineer at an events company is reviewing a pull request before an update ships. The page hosts a Zoom meeting, and he wants to know what should happen when an attendee navigates away, and whether the release timing needs a check. The Zoom plugin in Anthropic's knowledge-work-plugins repository answers both in step 5 of its Meeting SDK Web Component View preflight runbook, "Confirm Cleanup + Upgrade Posture".

For cleanup, the app should leave the meeting and release SDK resources cleanly. It should also remove listeners and subscriptions during component or app teardown, the point at which the component or app is shut down. For upgrades, the runbook says to re-check quarterly version enforcement windows before release updates. He reviews the teardown code for the first two items and adds the version window check to the release checklist.